**Our build machines already have the toolchain the agent needs. Can a Claude Managed Agents session run its bash commands there instead of in a hosted container?**

Tool execution can move to your own infrastructure. Set the environment's `config.type` to `"self_hosted"`, and the agent's tools run on your side.

The field has only one other value, `"cloud"`, which runs the session's container on Anthropic's infrastructure. That container is the agent's workspace, where bash commands, file operations and code execute.

What `"self_hosted"` relocates is tool execution. The agent loop itself runs on Anthropic's orchestration layer.